**Q: I have some spare time and would like to help with MCP's infrastructure. What is the group tackling first, and where can I see who's doing what?**

The first priorities of the Model Context Protocol (MCP) Infrastructure Working Group came out of its founding discussion. They are access and account provisioning, organization invitations, planning and voting tools, meetings, and Discord notifications and MCP bridges.

Tasks, owners, dates, and progress are to be tracked on a shared GitHub Project board. The charter describes that board as still to be created and says that it will be linked once it exists. Tasks are also tracked as GitHub issues in the relevant repositories, and contributors can take them on according to their availability.